On some platforms, the one listed route to Claude's non-English capabilities is the Messages API, with every model covered. Four platforms fall in this group for multilingual support: Amazon Bedrock, Amazon Bedrock (bedrock-runtime), Claude Models on Google Cloud (Google managed), and Microsoft Foundry. The Google Cloud label matters, because the separate Anthropic managed offering lists Managed Agents as well, while the Google managed offering lists the Messages API alone.